The structured outputs feature, which guarantees that Claude's responses conform to a schema, came out of beta on the Claude API on January 29, 2026. The release covered Claude Sonnet 4.5, Claude Opus 4.5, and Claude Haiku 4.5, the last of which had gained support on December 4, 2025. It brought expanded schema support, improved grammar compilation latency, and a simplified integration path with no beta header. On Amazon Bedrock and Microsoft Foundry, structured outputs remained in beta at that time.